**New to Managed Agents here. How do I log each time my agent asks its advisor model, and print what came back?**

Iterate over the session's event stream and match two events. In Claude Managed Agents (beta), each consultation with the advisor, the more capable model in the agent's roster, runs as a thread named `anthropic.advisor`. This Python loop assumes `client` and a running `session`:

```python
BETAS = ["managed-agents-2026-04-01"]

with client.beta.sessions.events.stream(session.id, betas=BETAS) as stream:
    for ev in stream:
        if ev.type == "session.thread_created" and ev.agent_name == "anthropic.advisor":
            print("consulting advisor", ev.session_thread_id)
        elif ev.type == "agent.thread_message_received" and ev.from_agent_name == "anthropic.advisor":
            print(ev.content)
        elif ev.type == "session.status_idle":
            break
```

The first branch marks a new consultation and gives its thread ID. The second carries the advice in `ev.content`, which can hold a `"redacted"` block when the advisor model's policy withholds it.